Two conditions must both hold for a Claude API fallback attempt to inherit `fast` speed under the `server-side-fallback-2026-07-01` beta header: the `/v1/messages` request sets `speed` to `fast`, and the organization can use fast mode on the substitute `model`. If either fails, the attempt gets `standard` speed, as it also does with an explicit `null`. The inheritance rule applies when a `fallbacks` entry omits its optional `speed` field, whose values are `"standard"`, `"fast"` or null. This entry, with a placeholder model, runs at `standard`:

```json
{"model": "<substitute model>", "speed": null}
```